**What the telemetry destination test sends**

`POST /v1/organizations/telemetry_destinations/{destination_id}/test`, a beta organization endpoint of the Claude API, sends exactly one test span to the chosen telemetry destination. The span is named `anthropic.test`, and the request carries the headers registered for that destination. There is one attempt and no retry. After that attempt, the endpoint reports what the destination answered.